**If everybody at Cyera can query data through Claude, what's left for the analytics team to do?**

The team's focus has shifted, according to Steve Klementowski, Cyera's VP of AI. He said everyone in the company is now doing self-service analytics, which he attributed to a pent-up need for the ability to do data analysis. In his account this has helped scale the analytics team. Its members spend less effort on doing the analytics and more on how to provide people with the data and the context around that data.